Priya, a platform engineer, knows that her company connected one of its own cloud buckets to its Anthropic organization months ago. She has the bucket's ID on a ticket and wants the record for that one bucket.

The Claude API's Get External Storage endpoint, part of the beta organization API, does this. An External Storage is a storage bucket in the organization's own cloud account, and the endpoint retrieves one of them by ID:

```
GET /v1/organizations/external_storage/{external_storage_id}
```

Priya puts the ID from her ticket in place of `{external_storage_id}`. It starts with `estrg_`, unless she calls through Claude Platform on AWS, where storage whose `provider_config.type` is `aws` uses its bucket ARN as the ID. The documented examples send the header `anthropic-beta: efs-2026-10-01`. The response is a `BetaExternalStorage` object describing that one bucket.